**Q: I've heard the Small Business plugin's ad-manager skill tells Claude not to merge platform and CRM numbers into a single figure. True?**

Yes, that is the instruction. Anthropic's ad-manager skill says "Never publish one blended figure," and gives the reason that owners forward these numbers to partners and lenders. Instead, Claude is told to report the ad platform's figure and the CRM's (customer relationship management system's) figure side by side, each labeled by who reported it. The owner still gets one number to steer by, but it is the CRM's cost per closed job rather than a blend, and the platform figure is labeled as the optimistic bound.